Sailors use a tablet app, backed by Rust, that streams passage-planning notes from Claude over a patchy link. The developer handles timeouts at the start of a request, yet failures halfway through a reply reach none of those arms.

The Claude API Rust SDK reports a failed call as a `CallError` and a stream that fails after it starts as a `StreamError`. The app has to match both types:

| Failure | On the call | In mid-stream |
| --- | --- | --- |
| Client timeout (the SDK stopped waiting) | `CallError::Timeout(error)` | `StreamError::Timeout(error)` |
| Connection failure | `CallError::Connection(error)` | `StreamError::Connection(error)` |

An error event that the API sends inside the stream matches `StreamError::Event(error)`. It never matches a check on HTTP status or an error code's class, because its status is the stream's 200 or is missing.